**What protects a key registration from removal?**

*I want to know what stands between a careless teammate and our registered KMS key on Claude Platform on AWS. We already deny `Delete*`.*

Your `Delete*` deny is not one of the protections. Removing a customer-managed encryption key (CMEK) registration is authorized by `DisableKey`, and both `DisableKey` and `RegisterKey` fall outside the `Create*`, `Update*`, and `Delete*` wildcards.

One built-in check exists: `DisableKey` is rejected while any workspace still uses the key. To block every write under `/v1/organizations/external_keys`, deny these three actions with `Resource: "*"`, since they are account-scoped:

```text
aws-external-anthropic:RegisterKey
aws-external-anthropic:UpdateKey
aws-external-anthropic:DisableKey
```